**We can't turn on betas in production. What are my choices when a tool's schema changes during a live conversation?**

You have two. On Claude API models with preserved thinking, such as Claude Opus 5.5, rebuilding the description or schema of a same-name tool changes the prefix that earlier `thinking` blocks were signed against, a Tier 2 (fixable) break. Without a beta, you can either keep sending the bytes you sent first for the life of that conversation and accept the stale definition, or offer the changed text under a new tool name. An append-only update that keeps the same name exists only under the `inline-tools-2026-09-15` beta, where a `tool_addition` carries the new definition.